When a user types "Plan my day.", an AI with the right skill (a folder of written instructions) opens its instruction file and follows it. Under the "# Day planner" heading, a "## Steps" list has it check email, check the calendar, and make one plan with a time for each thing. A second list sets rules, including this limit:

```markdown
## Keep in mind

- Don't reply to any email or change my calendar. Only make the plan.
```

The file is `day-planner/SKILL.md`, which belongs to day-planner, an invented example from Claude Academy that exists to show the idea.